Shrink on the way in, enlarge on the way out: that round trip belongs to the application whenever Claude operates a screen. First the captured screenshot or zoom image is reduced to fit within the model's limits, because the Claude API refuses an oversized one with a validation error and does no resizing of its own here. Afterward each coordinate Claude returns is converted to the real screen's dimensions. Both steps are required for images returned in a `tool_result` to the computer use and browser use toolsets.